Hannah runs code quality for a payments team. She wonders whether automated review would have caught last quarter's bugs, and she keeps a spreadsheet where she replays old changes by hand and marks hits and misses.

Claude Code's bundled `/eval-builder [question]` skill does this measurement. It tests `/code-review`, the skill that reviews a diff for correctness bugs, on the repository's past bugs and tunes `REVIEW.md` from the results. The same skill can instead test a Claude Approvals custom classifier.

```
/eval-builder Would /code-review have caught our past bugs?
```

The question is optional. Three requirements apply: a Claude subscription sign-in, Claude Code v2.1.346 or later, and feature-flag fetching. Hannah checks all three before retiring the spreadsheet.